**Hitting the organization's member limit while inviting**

An organization can be at the member limit that Anthropic set for it even when its joined members number fewer than the limit, because invitations that are still pending are counted too. Once the limit is reached, a further request to `POST /v1/organizations/invites` (Create Invite in the Claude API) is refused with HTTP 400. The response body identifies the cause by setting `error.details.error_code` to `org_member_limit_exceeded`.